Credit, debit, and prepaid cards are the payment methods that Anthropic accepts for the Claude Team plan. Any of the three card types can pay for the subscription. Other forms of payment are not accepted at this time, and that exclusion covers ACH bank transfers. The card an organization pays with becomes the payment method on file, which is charged at the beginning of each billing cycle.